**Deciding on encryption before deciding on storage**

A film post-production house already keeps the keys for its render farm and asset library in one key management service. Its developer is adding a Claude-based script breakdown tool and wants the same habit to carry over. The team hasn't settled whether Claude data will sit in its own bucket or with Anthropic.

A customer-managed key on Claude Platform suits either outcome. It encrypts the organization's data with a key that the organization holds in its own key management service, and it works in two setups:

- With Enterprise Frontier Safeguards (EFS), the beta Zero Data Retention offering for eligible organizations, which needs a customer-owned bucket. Using your own key is recommended there, and an Anthropic-managed key is the alternative.
- With Anthropic-managed storage, through Enterprise Data Controls, where it can turn on Access Transparency.

Accepting the EFS and Enterprise Data Controls terms grants both offerings.